**Getting a team calendar in front of Claude with a Google login**

An events agency's administrator is tired of reading out venue bookings whenever someone in the planning channel asks. She wants Claude to check the calendar itself, and she has a dedicated Google account ready.

Claude Tag's Google sign-in route takes a few clicks:

1. Open **Organization settings > Claude Tag > Claude's connectors** and click **Add**.
2. Select **Google Calendar**. The other Google entries are **Google Drive** and **Gmail**.
3. Review the connect form, which lists the Google hosts that the connector can reach. It has no scopes to choose.
4. Click **Sign in with Google Calendar** (or **Sign in with Google Drive** or **Sign in with Gmail**).
5. Approve the Google consent screen, and the credential is saved.

The first credential for a service is on in every workspace and channel once saved, so narrower reach has to be considered before step 4.